**A reviewer flagged `client.beta.messages.tool_runner` in my PR and says Claude's memory tool must be a beta feature that needs a beta header. Right?**

Not right. The memory tool is stable and requires no beta header: `client.messages.create` in Python accepts `{"type": "memory_20250818", "name": "memory"}` in `tools` as a normal request.

What your reviewer spotted is the SDK's convenience layer. The tool runner, which drives the tool-use loop for you, and the memory helpers such as `BetaAbstractMemoryTool` and `BetaLocalFilesystemMemoryTool` live in the SDK's beta namespace. That is why the Python call goes through `client.beta.messages.tool_runner`. The "beta" in those names tells you where the helpers live in the SDK, and it says nothing about a header for the tool.